**Troubleshooting: a forced tool call arrives with a second tool call**

*Applies to:* the Claude API with the Python SDK, on Claude Haiku 5.5 (`claude-haiku-5-5`). Claude Opus 5.5, Claude Sonnet 5.5 and Claude Fable 5.1 reject forced `tool_choice` with a 400 error, so this symptom does not arise from forcing on them.

**Symptom.** The request offers two tools, `print_sentiment_scores` and `calculator`, and sets `tool_choice={"type": "tool", "name": "print_sentiment_scores"}`. For most input the response holds what you expect: `stop_reason` is `tool_use`, and a single `tool_use` block gives the tool's `name` and the `input` Claude wrote. The tweet "Holy cow, I just made the most incredible meal!" returned only `{'positive_score': 0.95, 'negative_score': 0.02, 'neutral_score': 0.03}`. The tweet "I love my cats! I had four and just adopted 2 more! Guess how many I have now?" returned two blocks: the sentiment call and a `calculator` call with `{'num1': 4, 'num2': 2}`.

**Cause.** Type `tool` promises that the named tool gets called. It places no limit on other tools in that turn, so Claude Haiku 5.5 called the calculator in parallel.

**Fix.** When the application needs exactly one call, add `disable_parallel_tool_use` to the `tool_choice` object, next to `type` and `name`:

```python
tool_choice={
    "type": "tool",
    "name": "print_sentiment_scores",
    "disable_parallel_tool_use": True,
}
```

**Related check.** Haiku 5.5 may emit thinking blocks before a `tool_use` block, so select content blocks by their `type` rather than by index.